**Why the readiness check always passes**

Amara, a junior developer on a language school's React Native app, wrote `if (isInitialized())` before showing a button that opens a Zoom class. The check passes every time, even before setup has run.

The return type explains it. The Zoom plugin, a partner-built Claude plugin in Anthropic's knowledge-work-plugins repository, gives these signatures in its Wrapper API Reference for the Zoom Meeting SDK React Native package:

```ts
initSDK(config): Promise<boolean>
isInitialized(): Promise<boolean>
```

Both `initSDK(config)` and `isInitialized()` return a `Promise<boolean>`, a promise that later resolves to true or false. Amara tested the promise object itself, which JavaScript always treats as truthy. She needs to await each call and read the resolved boolean:

```ts
const initResult = await initSDK(config);
const ready = await isInitialized();
```